**The session list in agent view**

Agent view in Claude Code presents one list that contains every session the user has. Sessions appear there whatever their state: still running, waiting on the user, or done. Finished sessions therefore sit in the same list as active ones and as those that need a response. Anthropic announced the feature for the Claude Code CLI, the command-line interface, on May 11, 2026, describing it as a research preview.